**How one extra pixel adds a column of cost**

Widening an image from 980 px to 981 px raises what it costs in the Claude API, because width and height are each counted in 28-pixel steps and a partial step counts as a whole one. At 560 px tall, the narrower image takes 35 × 20 = 700 units and the wider one 36 × 20 = 720. These units are visual tokens, and the rule behind them is `ceil(width / 28) * ceil(height / 28)`.

```python
import math

print(math.ceil(980 / 28) * math.ceil(560 / 28))  # 700
print(math.ceil(981 / 28) * math.ceil(560 / 28))  # 720
```